After a turn that involved web searching, the research analyst in the Chat SDK × Claude Managed Agents quickstart gives the user a link to the session's Console trace. That link is a `LinkButton` inside a Chat SDK card, which also includes a `fallbackText`. The card's JSX lives in `src/card.tsx` and uses `@jsxImportSource chat`. The trigger is a call to `web_search` during the turn, and the function that closes every such turn with the card is `runTurn`. The project is in anthropics/claude-quickstarts under `managed-agents/chat-sdk`.